Pre-warming the prompt cache can't be done in a Claude API request that sets a fixed thinking budget with `budget_tokens`. The obstacle is the zero value that pre-warming relies on:

```json
"max_tokens": 0
```

The API answers that setting with a 400 error whenever the request also uses the `"enabled"` thinking type, which is the deprecated extended thinking mode.